# Worked example: checking a team's wish list against Claude Desktop on 3P

An engineering manager collects requests from her team before adopting Claude Desktop on third-party (3P), the deployment mode that routes inference through an organization-configured provider. She marks each one.

| Request | On 3P? |
| - | - |
| Chat, the Claude tab, Projects and Artifacts | Yes |
| Design and Slides | Yes |
| Memory and scheduled tasks | Yes |
| Code execution for analysis; file access, upload and export | Yes |
| Global languages | Yes |
| Auto mode in the Claude tab | Yes |
| Microsoft 365 and GitHub connectors | Yes |
| Local and remote MCP (Model Context Protocol) | Yes |
| Skills, plugins, hooks and plugin marketplaces | Yes |
| Code, with Auto mode and Fast mode in Code | Yes |
| SSH remote Code sessions and the iOS Simulator | Yes |
| Claude Security | Only as a plugin in the Code tab |
| Mobile and claude.ai web access | No |
| Sessions in Anthropic's cloud | No |
| Sharing between users | No |
| Voice mode | No |
| Claude Tag | No |

She adds two remarks for the team. A "Yes" is not always unconditional, since some 3P features have limits or need setup first. Every "No" row, along with Claude Security, is something Claude Enterprise has, and those gaps are enduring: Anthropic lacks the technical ability to bring such features to the local and third-party architecture of 3P. The two developers who asked for sharing and voice mode would need Claude Enterprise to get them.